To update a report section's synthesis, an agent in the Clinical Trial Forecast skill draws on what was written before, on the evidence extracted for that section and on the latest research answers. These live in three places:

```
knowledge/{{section}}.md
topics/{{section}}/SECTION.md
research/{{iteration}}/
```

The earlier synthesis in the first path may be missing. The new answers under the third path are named in the template's line `New answer files: {{answer_files}}`. The instruction to read all three comes from the skill's integrator prompt, `clinical-trial-forecast/prompts/integrator.md` in anthropics/life-sciences.